So that future diligence findings follow a team's own format rather than a generic template, the `/diligence-issue-extraction` skill in Anthropic's corporate-legal plugin (claude-for-legal repository) reuses the team's section structure, severity scheme and finding template. It learns these from two documents collected at setup: the usual diligence request list and a single issues memo from a deal that has already closed, since live matters are excluded. Claude requests them in step 2M-c, issues memo format, of the cold-start interview's M&A module.